# Self-check: four scenarios from self-hosted Claude Managed Agents

Each scenario concerns self-hosted Claude Managed Agents or the console, the webpage that its server serves at the API's address. Try to answer before reading the explanation.

**1. A platform team wants to run Claude Managed Agents on its own server but has no access. What is the first move?**

The team contacts its Anthropic account team, which is how access to self-hosted Claude Managed Agents is requested.

**2. A developer opens the server's console and reads that logging in isn't set up on this server. Can the developer get past it by entering the server API key?**

No. The console doesn't take that key, and the message calls for an administrator to set up sign-in.

**3. The issuer entry in the single sign-on setup has two values in `audiences`. One belongs to the application registered for the terminal login, and the other belongs to a different application. Does their order matter?**

It does. Console sign-in goes through the terminal-login application in the identity provider, and the console validates each token against whichever audience is first in `audiences`. The terminal-login application's audience belongs in that first position.

**4. Partway through a task, a session's badge in the console changes to Idle. A tool call card has two buttons on it. What is happening?**

The tool call is waiting for the user. Its card shows **Approve** and **Deny**, and the session is labeled **Idle** for as long as the call waits. The user decides by clicking one of the two buttons.